**Q: If my Claude batch takes nearly a whole day to run, does the clock for downloading results start once it finishes?**

It starts earlier than that. The Message Batches API keeps results available for 29 days after the batch's creation, not after its completion. Time spent processing therefore comes out of the 29-day window, so a batch that runs close to a full day leaves you roughly 28 days to fetch the output.

Plan around three figures in total. Most batches complete within 1 hour, the maximum is 24 hours, and results can be retrieved for 29 days counted from creation. Record the moment you create each batch and compute your download deadline from that timestamp.